**Complete Python snippet from Claude's pixel to my original image's pixel?**

*Something I can paste and run, please.*

Three steps are involved: compute the size Claude resized your upload to, divide Claude's point by that size, and multiply by the original size. This version uses standard-resolution-tier limits; swap in 2576 and 4784 for a high-resolution-tier model.

```python
import math


def count_image_tokens(width, height):
    return math.ceil(width / 28) * math.ceil(height / 28)


def resized_size(width, height, max_edge=1568, max_tokens=1568):
    def fits(w, h):
        return (
            math.ceil(w / 28) * 28 <= max_edge
            and math.ceil(h / 28) * 28 <= max_edge
            and count_image_tokens(w, h) <= max_tokens
        )

    if fits(width, height):
        return (width, height)
    if height > width:
        resized_h, resized_w = resized_size(height, width, max_edge, max_tokens)
        return (resized_w, resized_h)

    aspect_ratio = width / height
    lo, hi = 1, width
    while lo + 1 < hi:
        mid = (lo + hi) // 2
        if fits(mid, max(round(mid / aspect_ratio), 1)):
            lo = mid
        else:
            hi = mid
    return (lo, max(round(lo / aspect_ratio), 1))


x, y = 462, 653.5
original_width, original_height = 1075, 1520
max_edge, max_tokens = 1568, 1568

resized_w, resized_h = resized_size(original_width, original_height, max_edge, max_tokens)
rel_x, rel_y = x / resized_w, y / resized_h
print((rel_x * original_width, rel_y * original_height))  # (537.5, 760.0)
```

The 1075x1520 A4 page resizes to 924x1307, so Claude's (462, 653.5) lands at (537.5, 760.0) on the original.